**`path` structure in Create a Memory (Amazon Bedrock, beta)**

`path` sets the location of a new memory (a text document in a memory store) when you call the Claude API's beta Create a Memory endpoint on Amazon Bedrock. A typical value is `/projects/foo/notes.md`, which has the three segments `projects`, `foo` and `notes.md`. The value starts with `/` and has 1 to 20 segments. No segment can be empty, and none can be `.` or `..`. Paths are case-sensitive, so `/projects/foo/notes.md` and `/Projects/foo/notes.md` are different paths.